Before adding any outside tool, Tomasz, who manages operations at a small language school, wants to know who built it and whether anyone has confirmed who that developer is. A colleague has suggested a plugin for linking the school's Telegram bot to Claude.

The Claude marketplace listing for MakeBox Telegram Bot MCP answers both points. It names MakeBox AI as the maker, and it shows the plugin's developer tier as Verified. According to the marketplace, Verified plugins come from developers whose identity Anthropic has verified. So Tomasz can tell his colleague that Anthropic has checked the identity of MakeBox AI. The label, as the marketplace defines it, concerns who the developer is.